**Metadata for a skill that was never listed**

While building a desktop agent for accountants, Malik hits a gap. One set of month-end instructions points to a second set by address, and the second never appears in the server's catalog. His app can read the file, but it has no description to display and no checksums to compare against.

The retrieval method `skills/get` closes this gap. It belongs to the Model Context Protocol (MCP) Skills Extension, SEP-2640 (created 2026-04-23), in which a skill is a directory with a `SKILL.md`, identified by URI. However a host arrived at that URI, `skills/get` returns the skill's entry, meaning its metadata and file digests. This includes skills that no listing mentions.

Malik's app calls `skills/get` with the referenced skill's URI. Every server declaring the extension implements the method, answering for a skill that it serves and returning an error otherwise. SEP-2640 is Final and does not reflect later protocol changes.